**Q: If I deny a claude.ai connector in `deniedMcpServers`, that also holds in Claude Code cloud sessions, doesn't it?**

A: It does, starting with Claude Code 2.1.328. That release changed `deniedMcpServers` entries written in this form:

```
claude.ai <name>
```

Such an entry now applies to the named connector in cloud sessions and in self-hosted runner sessions too. The change extends where the entry takes effect, and it is specific to entries of the `claude.ai <name>` form, where `<name>` stands for the connector being denied.